# Design note: a stock lookup tool for a Java application

**Context.** A shop application already has an `InventoryService` object. Claude should be able to query it through the tool runner, the beta helper in the Claude Java SDK that runs tools when Claude calls them.

**Design.** The tool is a `BetaRunnableTool`, which joins two parts: an input class that describes the call, and a function that carries it out.

```java
@JsonClassDescription("Check how many units of a product are in stock")
static class CheckStock {
    @JsonPropertyDescription("The product code")
    public String code;
}

static class InventoryService {
    String stockFor(String code) {
        return "{\"units\": 12}";
    }
}
```

```java
InventoryService inventory = new InventoryService();

BetaRunnableTool checkStock = BetaRunnableTool.of(
    CheckStock.class,
    input -> BetaToolResultBlockParam.Content.ofString(
        inventory.stockFor(input.code)));
```

**Descriptions are annotations.** The text in `@JsonClassDescription` becomes the tool description. Every public field gets a `@JsonPropertyDescription` that explains its parameter.

**The class drives the rest.** From `CheckStock`, the SDK works out the JSON schema, the parsing of the input and the tool name. The name is the class name in snake case, here `check_stock`, so choose class names with the tool name in mind. The SDK also marks the tool with `strict: true`, which is strict tool use.

**The function sees typed data.** Its argument is a parsed `CheckStock` instance, so `input.code` is an ordinary field read. Its return type is `BetaToolResultBlockParam.Content`, and `ofString()` wraps text into that type. The stock figure is structured data, so it travels as a JSON string.

**The service stays outside the input class.** Since the function is a lambda, it can refer to `inventory` directly. The same pattern suits a database client or an API wrapper that the application already owns.